One bad session from the claims-sorting agent at a pet-insurance comparison site brought an email but left the agent running, even though the developer had switched on automatic halting. He suspects a bug.

This is the expected behavior of risk detection in self-hosted Claude Managed Agents, where Claude reviews sessions every day. High-risk sessions, in which an agent did something risky, found a way to do it, or attempted to, drive two separate responses. The email goes out when a daily check finds new high-risk sessions. Automatic pause has a higher bar: with the setting on, the server pauses an agent when a check finds three or more high-risk sessions in 24 hours.

A single high-risk session is below that threshold. If the developer wants the agent stopped now, he can pause the flagged agent himself.